`thread_sessions` is an in-memory Python dictionary in the Claude Cookbook's Slack data analyst bot. Its keys are `thread_ts` values, which identify Slack threads, and its values are Claude Managed Agents session IDs. The mapping makes follow-up replies land in the same session, and sessions stay open for those replies. For production use, persist the mapping and archive sessions when their threads go stale.

```python
thread_sessions: dict[str, str] = {}

# after the session is created
thread_sessions[thread_ts] = session.id
```